# Design note: the two sides of the MCP tunnel proxy

The proxy for MCP tunnels on Claude Platform (research preview) has a listening side, where requests arrive, and an upstream side, where it connects to MCP servers. Its configuration fields divide along that line, and both sides have TLS settings that should not be confused.

**Listening side.** `listen_addr` sets the address and port, while `tls.cert_file` and `tls.key_file` locate the proxy's own server certificate and private key. All three are mandatory, as is `routes`, the map that links hostnames to upstream URLs.

**Upstream side, addresses.** Out of the box, the proxy may connect only within the RFC1918 private ranges, the default of `upstream.allowed_ips`. The field takes IPv4 CIDR ranges or individual addresses. Setting `upstream.disable_ip_validation` to `true` removes IP validation altogether; its default is `false`, and it cannot be combined with `allowed_ips`.

**Upstream side, trust.** The `upstream.tls.*` fields govern which certificates the proxy believes when a route uses `https://`. No CA file is configured by default and the system bundle is not trusted by default, so such a route starts with no trust anchor. Supply a bundle through `ca_file`, enable `include_system_cas`, or do both.

An illustrative fragment for an internal HTTPS server:

```yaml
routes:
  wiki.tunnel.example.com: "https://wiki.internal.example.com:8443"
upstream:
  allowed_ips:
    - 10.20.0.0/16
  tls:
    ca_file: /certs/internal-ca.pem
log_level: warn
shutdown_timeout: 30s
```

**Operations.** The fragment chooses `warn` from the four logging levels (`debug`, `info`, `warn`, `error`) in place of the default `info`. It keeps `shutdown_timeout` at its default `30s`, the time that in-flight requests are given during graceful shutdown.